A sailing club's race-rules assistant rebuilds its tool descriptions from a database on every request. After an admin rewords one description mid-regatta, open chats on Claude Fable 5.2 (`claude-fable-5-2`) return 400 errors, and the retry loop never recovers.

The cause is the prefix check in the Messages API. Claude Fable 5.2 accepts a `thinking` block, the record of its earlier reasoning, only against the same `system` prompt, `tools` and preceding messages that it was produced with. The reworded tool changed that prefix, so sending the old blocks back fails the check.

Retries can't help, because an identical request body carries the same mismatch and gets the same 400 error. The fix belongs in how the request is built: load `system` and `tools` once when the session starts, reuse them unchanged, and only add new messages at the end.